An administrator of a third-party (3P) Claude Desktop deployment who saved a Salesforce entry before the 2026-12-15 release may still have `claude-prod` in it. That value has to be replaced with `claude-prod-ga`. The edit became necessary because Claude Desktop v19.28495.1 switched to Salesforce's generally available plugin, a change made to the Salesforce marketplace preset.